Lena heads marketing at a furniture company with offices in several cities. Sales decks arrive from each office in different fonts and colors, and one team still uses last year's look. She wants a way for everyone's materials to match without reviewing each file herself.

Gamma, the AI content creation platform listed on the Claude Marketplace, offers three features aimed at this: brand kits, workspace templates and smart layouts. Its listing groups them under staying "on brand at scale" and says they keep every deck and doc consistent across an entire organization. The scope matters for Lena, because her problem spans offices and covers documents as well as slides. She would have her teams build their decks and docs in Gamma using those brand kits, templates and layouts. The promise of organization-wide consistency is Gamma's, as written in its marketplace listing.